**Q: So my agent kicked off a workflow and now a bunch of agents are working away in the background. Can I peek at what each one is doing? And if one asks for a tool result, or I want them all to quit, where do I do that?**

You can watch them all. In Claude Managed Agents (beta), each agent in a workflow run (the execution of a multi-agent program your agent wrote) works in its own session thread. The server creates these threads as the workflow needs them.

List, read, and stream them the same way you would any child thread. Their tool calls can be answered from the primary stream, which is the session's event stream. Stopping goes through the agent: ask the session's agent to stop the run.